**`failed_check_accepted_risk`**

The `status` value `failed_check_accepted_risk` appears on a control in Claude's Compliance API security posture response (`GET /v1/compliance/organizations/{organization_id}/security_posture`) when two things hold together: the automatic check fails, and an accepted risk is in effect. The control's overall result is reported separately in `rating`, where the value `passed` includes controls with an accepted risk in effect, whether they are automatic or manual.